**`ANTHROPIC_DEFAULT_OPUS_MODEL` and unknown model families**

`ANTHROPIC_DEFAULT_OPUS_MODEL` chooses the Opus version for a Claude Code subagent in the unknown-family case. That case arises when Claude Code can't tell which family the parent conversation's model belongs to, such as with an Amazon Bedrock ARN it can't look up. A subagent using the `opus` alias then runs on its parent conversation's model. The behavior is limited to the `opus` alias and to providers other than the Anthropic API.